When Claude Code sends an untranslated Anthropic model ID to Mantle, the cause is that Mantle supports a subset of model versions and the requested one falls outside it. For supported versions, Claude Code converts the Anthropic ID to a provider-specific ID on its own, which it likewise does on Amazon Bedrock and Google Cloud's Agent Platform. To control what gets sent for a version beyond Mantle's subset, cover that ID with an entry in the `modelOverrides` setting.